A property-listing importer retries every failed request automatically. Its developer needs a safer rule for refusals that follow output which didn't match the schema.

This case belongs to server-side fallback, a Claude API beta (header `server-side-fallback-2026-07-01`) that retries refusals on another model. With structured outputs or strict tool use, and a requested or fallback model later than Claude 5.5, such a refusal can come back with no further attempt. The fallback credit token, which a developer redeems on their own retry, depends on the output type. A mismatched tool call leaves the refusal without a token. With mismatched JSON output, redeeming the token can return a 400 error.

The importer should branch on that 400. If no server tool ran, it sends the request again without the token. If one did run, it returns the error to its caller, since retrying would run the tool again and bill it again.